**SoupX, CellBender, scDblFinder and scran after QC**

Correcting ambient RNA in single-cell RNA-seq data is the job assigned to SoupX and CellBender, while detecting doublets falls to scDblFinder. Normalization can be done by log-normalizing or with scran. These pairings of step and tool apply to downstream analysis once quality control (QC) is finished, and they are the ones listed by single-cell-rna-qc, a skill within the bio-research plugin in Anthropic's knowledge-work-plugins GitHub repository.